Picture a slow tool that runs for minutes in Claude Managed Agents while your app sends another message and gets a reply. With the async tools beta this is possible because something other than the agent waits for the tool. The tool returns its result to that intermediary, which passes its own output on to the agent. The intermediary is the script that the agent wrote to make the call.